A dental lab's order-intake tool is written in Python with the OpenAI SDK, and its developer has started a hand-kept allow-list of Claude models "known to work with this client." Each new name sits blocked until someone tries it by hand.

The list serves no purpose. Anthropic's OpenAI SDK compatibility layer, which lets an official OpenAI SDK call the Claude API, is available on every Claude model. On the Claude API it is offered through the Messages API, with the status Available for all models. Trying another model means changing the `model` string:

```python
import os
from openai import OpenAI

client = OpenAI(
    api_key=os.environ.get("ANTHROPIC_API_KEY"),
    base_url="https://api.anthropic.com/v1/",
)

response = client.chat.completions.create(
    model="claude-haiku-5-5",
    messages=[{"role": "user", "content": "Summarize: two crowns, shade A2."}],
)
```

Individual parameters such as `temperature` still behave differently by model. The layer is meant mainly for testing and comparing models and is not considered production-ready for most use cases.